Upgrading Claude's web search tool from `web_search_20250305` to `web_search_20260209` or a later version affects data retention eligibility. The newer versions filter results with code by default (dynamic filtering), and for that reason they are not eligible by default for Legacy ZDR, EFS ZDR or HIPAA readiness. The tool as a whole is eligible for Zero Data Retention, with restrictions for Covered Models. The switch that disables dynamic filtering is `allowed_callers`:

```json
{"type": "web_search_20260209", "name": "web_search", "allowed_callers": ["direct"]}
```